# Moving a Cowork task to Claude Code without losing context

You can continue a Cowork task in Claude Code in the Claude Desktop app without starting over. Begin inside the task by choosing **Download task data**. The download arrives zipped, so unzip it, then open the resulting folder in Claude Code. With that folder open, one command resumes the work with your context:

```
/port-task-data
```